Ahead of an investment committee meeting, a family office's chief investment officer expects one question: how much does this bond gain or lose if interest rates jump or fall sharply?

The LSEG Financial Analytics Plugin's `/analyze-bond-rv` command includes a stress test for that. In its fifth step, Claude calls the `yieldbook_scenario` tool with five parallel rate shifts, meaning the whole curve moves by the same amount: -100bp, -50bp, 0bp, +50bp and +100bp, where bp stands for basis points. The set covers two rate declines, an unchanged case and two rate increases. For each of the five scenarios, Claude extracts the price change and the P&L (profit and loss). Those results become the scenario P&L table in the command's final report, which gives the officer a row to point to for each rate move.